Libraries and Directory management are two admin permissions available to custom roles on Claude Enterprise plans. Libraries, at View or Manage, opens the Plugins & skills page and the Connectors page in organization settings. Directory management, at Manage, opens the Directory page. When Libraries is set to View, Plugins & skills is read-only: it has no Add menu, no availability settings, and no way to approve or deny publish requests.